Java LSP (Eclipse JDT.LS) is a plugin listed on the Claude marketplace at claude.com/marketplace/plugins/jdtls-lsp. It integrates the Eclipse JDT Language Server, abbreviated JDT.LS, with Claude Code. The listing summarizes it as "Java language server (Eclipse JDT.LS) for code intelligence," and its stated aim is to provide Java development support while a developer works on Java projects in Claude Code.